A bug report reached the developer of a print-on-demand shop's security monitor: an administrator had marked a Claude setting as finished, yet the monitor still flagged it. The developer suspected stale data and reran the fetch, with the same outcome.

The monitor reads the Compliance API endpoint for Security posture, the claude.ai page that rates settings against Anthropic's recommended controls. The item is an automatic control, one whose current value is checked against a recommended value. The administrator's mark is an attestation, a person's statement, with the value Completed (`completed`).

A Completed attestation in effect normally gives a control the result Passed. In the endpoint response, however, an automatic control attested as Completed while its check fails is `failed`. The monitor is reporting correctly, and the next step is to compare the actual setting with the recommended value.